**What exactly goes in `messages` on turn two?**

*I sent "Hello, Claude" through the Messages API and got `[{"type": "text", "text": "Hello!"}]` back as `content`. What does my next request contain?*

Everything so far, plus the new question, because the Claude Messages API is stateless by default. Start with the earlier turns, add the response's `content` unchanged as an `assistant` message, and finish with the next `user` message. In the Python SDK:

```python
import anthropic

message = anthropic.Anthropic().messages.create(
    model="claude-opus-5-6",
    max_tokens=1024,
    messages=[
        {"role": "user", "content": "Hello, Claude"},
        {"role": "assistant", "content": [{"type": "text", "text": "Hello!"}]},
        {"role": "user", "content": "Can you describe LLMs to me?"},
    ],
)
```

Repeat the pattern on each turn. Leave the returned `content` untouched, since it can hold `thinking` and `tool_use` blocks.